**Which headers a gateway should pass along**

Olu administers an internal proxy that strips every header not on an approved list. A product team wants to retire old Claude API environments through the proxy, and Olu needs to know which Anthropic-specific headers to let through.

The call in question is the beta Archive Environment endpoint, `POST /v1/environments/{environment_id}/archive`, which archives an environment by ID so that it cannot be used to create new sessions. It accepts three headers, each marked optional:

- `anthropic-version`, a string
- `anthropic-beta`, an array of AnthropicBeta values
- `anthropic-workspace-id`, a string

Olu adds those three names to his list. All documented example requests send the first two, as `anthropic-version: 2026-10-21` and `anthropic-beta: managed-agents-2026-04-01`. The example for Claude Platform on AWS also sends `anthropic-workspace-id`. Authentication headers, such as `Authorization: Bearer` with an API key on api.anthropic.com, have to pass through too.